`bitmovin-observability-ad-report` is a skill in the Bitmovin plugin for Claude that produces a snapshot-style ad operations report for a Bitmovin Analytics license. Its description says to use it whenever someone asks for things like an "ad ops report", "ad health check", "ad funnel", "weekly ad review" or "VAST error breakdown".